The siege skill of the math-proof plugin double-checks any claimed solution to its goal, the target claim set by the judge. When a worker's answer holds a complete written proof or disproof of the goal, two more workers check that exact text line by line. Once both pass it, the judge either concludes or raises the goal to a more significant statement. Before round MIN_ROUNDS, this route is the only way the judge can conclude.